A site reliability engineer, Kwame, parses shell activity from Claude Code's OpenTelemetry events. His script reads a description field from every Bash event and crashes on some of them, even though they all report `tool_name` as `Bash`.

Two different tools share that name. With `OTEL_LOG_TOOL_DETAILS=1`, the `tool_parameters` JSON string on a `claude_code.tool_result` event from Claude Code's Bash tool holds `bash_command`, `full_command`, `timeout`, `description` and `dangerouslyDisableSandbox`. The desktop app's workspace Bash tool also reports itself as `Bash`, but its parameters are limited to `bash_command`, `full_command` and `timeout`.

Kwame's parser can rely on those three shared fields and should treat `description` and `dangerouslyDisableSandbox` as optional. Without `OTEL_LOG_TOOL_DETAILS=1`, neither tool's Bash parameters are included in the event.